A merchant who wants Claude to manage products and orders in a Shopify store needs the Shopify connector. A person who wants an approved purchase paid for needs Shop Pay, Shopify's wallet, which works only in Claude Duet (a research preview on Pro and Max plans in the US). Setting up one does not set up the other, because the connections are made independently, and neither depends on the other to work.